Belonging to a group is not enough to open a Claude project shared with that group; the person must also be a member of the organization the project belongs to. The reason is that groups may cover several child organizations while the project remains scoped to its own. For members who meet that condition, access holds even when their organization can't see the group, because being findable in the picker is all that group visibility governs. Sharing projects with groups is in beta for Enterprise plans.